Kenji built a dashboard that shows what his coding agent's helpers return. Often the delegation call comes back with no findings in it, and the findings turn up later in the conversation. Other times the call takes a while and contains the full answer. He suspects a bug.

Both cases are normal in the Claude Agent SDK. A subagent, which is a separate agent instance that the main agent spawns through the Agent tool, runs in the background by default. The Agent tool result then carries `status: "async_launched"`, and the subagent's report arrives in a later turn. When Claude's next action depends on the report, Claude waits instead: the call blocks and returns `status: "completed"`. Kenji's dashboard should handle both statuses and treat `"async_launched"` as a launch notice whose report is still to come.